A release engineer named Tobias runs a Model Context Protocol (MCP) server whose tools include both reading build status and triggering deployments. A CI pipeline connects with no person present. During review, a colleague notices that any caller holding a valid token can run any tool, including the deployment one.

The pipeline authenticates through the MCP OAuth Client Credentials extension (`io.modelcontextprotocol/oauth-client-credentials`), which issues access tokens to automated systems without interactive user approval. A server accepting those tokens has two mandatory checks. First, it validates the access token and its audience on each request. Second, it ensures that the token includes the required scopes, meaning the granted permissions, for the operation being requested. Tobias had built only the first. He adds the scope check, so that a deployment call proceeds only when the token includes the scopes that this operation needs, however valid the token is otherwise.